**Questions and answers: availability and data handling for async tools in Claude Managed Agents**

Async tools let an agent in Claude Managed Agents respond and work while its tool calls are still running.

*What is the release status, and which header is required?*
The feature is in beta. The required beta header is `managed-agents-2026-04-01`.

*Which platforms offer it?*
Three do, each in beta: the Claude API, Claude Platform on AWS, and Claude Models on Google Cloud (Anthropic managed).

*Which models can I choose?*

| Family | Model IDs |
| --- | --- |
| Claude Fable | `claude-fable-5-2`, `claude-fable-5-1`, `claude-fable-5` |
| Claude Mythos | `claude-mythos-5-2`, `claude-mythos-5-1`, `claude-mythos-5` |
| Claude Opus | `claude-opus-5-6`, `claude-opus-5-5`, `claude-opus-5`, `claude-opus-4-8` |
| Claude Sonnet | `claude-sonnet-5-6`, `claude-sonnet-5-5`, `claude-sonnet-5` |
| Claude Haiku | `claude-haiku-5-5` |

Claude Platform on AWS lists every model here apart from the Claude Mythos row.

*Is the feature eligible for zero data retention (ZDR)?*
It is not, except for self-hosted Managed Agents under Legacy ZDR.

*How long do transcripts last?*
Sessions are stateful resources, and a transcript persists until you delete it.

*Will the session's events show the scripts that the agent writes to call its tools?*
They won't. No event shows a script or a script's output. A tool call that runs produces the same types of events as in a session without async tools. What differs is the order, since events from the agent's other work may arrive between a call and its result.